The auto-generated PIN flow is how the Zoom Cobrowse SDK connects an agent to a customer when the app supplies no code of its own. It has four steps, as laid out in the Zoom plugin's get-started guide. First the customer clicks "Start Support Session". Zoom then generates a 6-digit PIN, which is displayed to the customer. The customer shares that PIN with the agent, and the agent enters it to connect.